A developer who wants Logfire observability in a Python application can find a plugin for that purpose in the Claude marketplace. The plugin is called Logfire, and it comes from Pydantic. Python is the language the listing names as its target, and the listing's description opens with the words "Add Logfire observability to Python applications".